While comparing notes on the MCP tunnel to their inventory server, a grocery chain's engineer and a Claude Enterprise Owner find a token on the tunnel's page that neither remembers. They need to decide whether it is a real warning sign.

The tunnel check defines "unknown" with two tests that must both hold: no cluster or host uses the certificate or token, and no Owner recognizes it. If both hold, the Owner revokes it.

One exception blocks revoking certificates. It applies when a case such as a failed certificate authority (CA) replacement exists, a running proxy might still serve that CA, and its fingerprint wasn't recorded. Then the Owner revokes no certificate and contacts the Anthropic account team.

Whether or not the unknown item gets revoked, the team responds to a compromised MCP tunnel. That response archives the tunnel, which is permanent, and replaces it with a new one.